# The FederationRuleWorkspace object

In the Claude API, the link between a workload identity federation rule and a workspace is described by a `FederationRuleWorkspace` object. The Add Federation Rule Workspace endpoint, `POST /v1/organizations/federation_rules/{federation_rule_id}/workspaces`, enables a rule for a workspace and returns this object as the record of that enablement.

It has six fields. Two of them identify the pair: `federation_rule_id` is the tagged ID of the rule, and `workspace_id` is the tagged ID of the workspace for which the rule is enabled. The `type` field always reads `"federation_rule_workspace"`. The `created_at` field is a date-time string, for example `2024-10-30T23:58:27.427722Z`, marking when the workspace was enabled for the rule.

The other two fields can be null. The `created_by_actor_id` field names whoever enabled the workspace for the rule, as a tagged ID that begins with `user_` or `svac_`; it is null when the actor is not known. The `workspace_name` field holds the workspace's display name, but it is filled in only when listing. In the response to the enable call it is null.

The endpoint is idempotent, meaning that repeating the same request does not produce a second result. If the rule is already enabled for the workspace, calling the endpoint again hands back the existing enablement rather than a new one. The `FederationRuleWorkspace` object in that second response therefore describes the enablement that was already in place.